**We show a spinner until Claude's report is finished, and testers think the app has frozen. Any fix besides a faster model?**

Turn on streaming. With it, the Claude API starts sending the response back before the full output is complete, so your testers watch the report appear in real time. That can significantly improve perceived responsiveness, meaning how fast the application feels to the person using it.

Your code gains flexibility too. Because output can be processed as it arrives, you can update the user interface piece by piece or carry out other tasks in parallel. A relevant metric once you stream is time to first token (TTFT): the time from sending the prompt until the model generates the first token of its response.